**Submitting a connector to the Claude Connectors Directory**

Submission to the Connectors Directory, Claude's catalog of connectors, follows a set order. The developer starts with the connector pre-submission checklist and then submits the connector. Anthropic scans the submitted server automatically for policy compliance and, by default, approves it as a Community connector, the label for third-party connectors that are screened but not reviewed in depth. After approval, the developer publishes the connector.